Last week Aisha, a hobbyist learning Rust, wrote a program that offers forecasts and weather alerts as tools, following the Model Context Protocol (MCP) server quickstart. This week she built a chatbot from the Rust version of the MCP "Build an MCP client" tutorial, and she wants the two to talk to each other.

The Rust client takes the command that starts the server as its arguments after `cargo run --`. For the Rust weather server, that command is the path to the compiled binary, so Aisha has to build the server first. She then runs a command similar to this one from her client project:

```bash
cargo run -- ../weather-server-rust/target/debug/weather
```

The exact path depends on where her server project lives. The weather server's code is in the `weather-server-rust` folder of the `modelcontextprotocol/quickstart-resources` repository.